Before promising her manager a complete index of AI-assisted coding work, a developer at a map software company surveys how colleagues launch Claude Code. Some sign in with their Claude Enterprise account, and others use different routes.

The Compliance API local session endpoints return transcripts for the first group. Three kinds of Claude Code session are not captured:

- Sessions authenticated with a Claude Console Developer API key.
- Sessions run through a third-party cloud platform: Amazon Bedrock, Google Cloud, or Microsoft Foundry.
- Claude Code cloud sessions, which run on cloud infrastructure instead of the user's machine. These include cloud scheduled tasks, formerly called routines.

A cloud session is captured only when it belongs to a project in the new projects experience, which the remote session endpoints cover in beta. Her index should state these gaps.